The On-Call Kit verifies Claude Tag provisioning with two messages sent from the on-call channel in Slack:

1. `@Claude what can you access from this channel?`
2. `@Claude read ONCALL.md from {{repo}}`

The first should return a list matching what the admin attached. In the second, `{{repo}}` stands for the team's repo; if Claude can read it, the kit's Phase 4 gate passes and routines can be installed. A failure in either means the access bundle (Claude Tag's service-account credentials) is missing that piece, and the admin should be sent the specific gap rather than the whole checklist again.